A developer's migration helper moves old websites to a new framework. It hands out parallel assignments from a hard-coded list of folders, and on unfamiliar projects half the assignments point at folders that don't exist.

Anthropic's orchestration mode example for the Claude API suggests looking before dividing. Its custom `Workflow` tool, which runs subtask prompts as parallel agents, carries this advice in its description:

> A useful default is hybrid: scout inline first to discover the work-list, then fan out over it.

Scouting inline means that the main agent examines the task itself before calling `Workflow`. The work-list is the set of items that the scouting turns up, and fanning out means assigning those items to subagents through the tool's `subtasks` array. For the migration helper, the developer drops the fixed folder list and puts this sentence in the orchestration tool's description, so the instructed plan follows the project's real contents.